**Cosine similarity in tool search**

Cosine similarity is the measure of closeness between embedding vectors in the Claude Cookbook's Python recipe "Tool search with embeddings". An embedding vector is a numeric representation of a text's meaning, and two texts with similar meanings have vectors that lie close together in vector space. The recipe applies the measure to a search query and each tool, which indicates how well the tool's meaning matches the request.